**What an accountant needs from month-end payroll data**

An accountant needs the number of payroll runs and the totals for the month, according to the Close Packet Format Reference in Anthropic's small-business plugin. For that reason no employee is named and no individual's pay is shown. One caveat depends on where the contractor figures came from: if Gusto provided that row, a footnote reads "Contractor payments cover US contractors only." Both rules govern the Payroll sheet of the month-end-prep skill's close packet workbook.